A product manager named Tunde has an afternoon to prepare before his team lets an automated agent build a volunteer-scheduling app. He wonders which document deserves his effort and what belongs in it.

For the Long-Horizon Coding Agent Demo, Anthropic's archived AWS re:Invent 2025 repository that builds full-stack applications from GitHub issues, the README names `BUILD_PLAN.md` as the most important file, because it tells the agent exactly what to build. Tunde should cover six areas:

- Project overview: what the app does and who it is for
- Technology stack: framework, build tools, styling, backend
- API specification: endpoints and request/response schemas
- Data models: entities, relationships, database design
- UI specification: pages, components, layout
- Test requirements: which tests to write and how to run them

A complete example to model his own on is `prompts/canopy/BUILD_PLAN.md`.